Participants who already have video on must be rendered manually by an app that joins a Zoom Video SDK for Web session partway through. An app that relied only on its remote-video listener would miss them. The reason, as the Zoom plugin for Claude explains, is that the newly joined client won't receive `peer-video-state-change` events for those existing participants. The manual step checks each participant and attaches video directly:

```javascript
if (participant.bVideoOn) {
  const element = await stream.attachVideo(
    participant.userId,
    VideoQuality.Video_360P
  );
}
```